**Q: Why does every morning plant pulse open with machine lockouts, even on a quiet day?**

The morning-plant-pulse skill in Claude for Manufacturing has the `lockout` key of `pulse_model.json` lead both the page and the reply on every run, in the words of the `safety:` lines that the engine `pulse_compute.py` prints. The key holds `assets` and `down`, the machines to lock out, and `always`, the standing lockout line. It also holds `cannot_tell`, used when a downtime or maintenance export is missing, unreadable, empty or may not be last night's.

Its inputs are wider than those of the figures. The lockout list reads every downtime, maintenance and output file, whereas the figures use one file per kind of export, and for maintenance the newest.